**`ANTHROPIC_API_KEY` for Claude Tag in Terraform**

`ANTHROPIC_API_KEY` is the environment variable from which Anthropic's Terraform provider reads its key. To manage Claude Tag, meaning Claude's settings in Slack channels and workspaces, set it to an Enterprise Admin API key. The key needs the `read:claude_tag` scope, and it also needs `write:claude_tag` to apply changes. The underlying Claude Tag API is in beta and is open to Claude Enterprise organizations only.